A Claude Tag agent ID identifies Claude in one Slack channel and forms the end of its identity token's subject. It is not permanent. When a channel is deleted and recreated, the new channel's agent has a new ID. The ID can also change when the channel is shared with another workspace in your Enterprise Grid, or when it stops being shared. In either case, update the Google Cloud attribute condition, the IAM grants and the VPC Service Controls rules that name the agent.